Someone who wants to administer MongoDB Atlas resources and also read or write the data in their clusters, with Claude as the interface for both, can use a single plugin for that. The Claude marketplace lists it under the name MongoDB Atlas, with an "Add to Claude" button. According to the listing, it lets users manage Atlas and query their data directly through Claude, and its access to cluster data includes writing as well as reading.